A dashboard that shows all agents, then opens one and displays its versions, calls three routes on Claude Platform on AWS but needs only two IAM actions. The overview call, `GET /v1/agents`, is authorized by `ListAgents`. The detail call `GET /v1/agents/{id}` and the versions call `GET /v1/agents/{id}/versions` share a single action, `GetAgent`.